An enablement program for Claude Cowork sequences three kinds of support: training, office hours, and self-serve resources. The sequence is arranged for each cohort, meaning each group of users in the rollout. Claude Academy covers this activity in its "Design enablement program" resource, one of four team-training resources on the "Set up and govern Cowork" page.